Oleg supports a regional library whose staff use both a modern web catalog and an old desktop program, and he wants one screenshot size that suits both. Anthropic's May 2026 computer use guide recommends starting with 1280x720, which it calls a safe, practical default for most use cases. It gives three reasons. The size uses about 80% of the pixel budget (921,600 pixels against the Claude 4.6 family's 1.15 megapixel limit), it stays well within both the long-edge and total-pixel limits, and it is a standard resolution that models have seen during training. Anthropic adds that it works well for both modern web UIs and legacy desktop applications, which covers Oleg's two systems. If he runs Claude Opus 4.7, the guide suggests starting at 1080p instead.